**Q: Since the unfinished block never goes back in `messages`, I can throw that half-written text away after a pause, correct?**

Keep it. It's true that with Resumable Messages (beta header `resumption-2026-10-08`) the items in `incomplete_content` are informational and aren't sent back, because a valid resumption token lets the block complete with all of its output. The saved text is your safeguard for the case where you have to continue the turn without a token, for example after the token passes its 24-hour expiry.

A paused response carries the text like this:

```json
"incomplete_content": [{ "type": "incomplete_text", "text": "Chapter 4 covers", "citations": null }]
```

Store the `text` value next to the request, the complete blocks, the last token and the latest `container` ID, if there is one.